Kofi runs a small support-desk tool that uses a Model Context Protocol (MCP) feature slated for retirement. He plans to stay quiet for now and object later, when a second proposal comes up to delete the feature.

No second proposal is required. Under SEP-2596, the MCP feature lifecycle policy created 2026-04-17, deprecating a feature requires a SEP (a proposal that goes through community review), but removing it does not. The two questions that need review, whether to retire the feature and which migration path to offer, belong to the deprecation SEP. Once that SEP is Final, the project has committed to removal and fixed the earliest date, so carrying it out on schedule adds no new judgment.

Kofi should raise his concerns while the deprecation SEP is under review. After it is Final, extending the window or restoring the feature takes a new SEP.